**Counting calls: a short response on models later than Claude 5.5**

A trip planner expects a flight search and a hotel search but finds only one `tool_use` block, and the Claude API reported no error. On models later than Claude 5.5, this can follow a strict call whose input broke its schema or that named a client tool absent from the request. The rarer outcome is the stop reason `schema_enforcement_failed`, which means the response should be discarded unexecuted. Both outcomes stem from a mismatched call under strict tool use (`strict: true`).